`anthropic_service_account` needs a lifecycle setting whenever a federation rule targets it. In the Anthropic Terraform provider, renaming the account replaces it, and the Claude API refuses to archive the old account while a rule still points at it. Setting `create_before_destroy` has Terraform create the replacement first:

```hcl
resource "anthropic_service_account" "ci" {
  name = "research-ci"

  lifecycle {
    create_before_destroy = true
  }
}
```